**Case study: a translation service that wanted a smaller bill and fast replies**

A small company translates product listings through the Claude API. Merchants use the service from a web form and wait on screen for the result. The monthly bill had grown, and the lead developer, Amara, had to choose where to begin.

The claude-api skill offers sibling workflows, and the choice depends on which constraint binds. `latency-optimize` is meant for response time, and `cost-optimize` is meant for spend. Merchants were content with the current speed, so Amara ran:

```
/claude-api cost-optimize
```

The workflow proceeds through ordered steps. It opened with Step 0, which fixes the scope, the quality bar and the baseline. Its coverage then spans request shape, caching, loop structure, output, batching, effort and model, and it closes at Step 4 by delivering a cost profile along with the changes.

Batch processing appeared among the candidates. It is classed as a free win, a lever that lowers cost with no loss of output quality. Amara noted that the label says nothing about waiting time, and batch adds more latency than any other cost lever. A second candidate, re-running failed translations at higher effort, also makes the affected merchants wait longer.

Speed had not been the reason for the project, but it still mattered to people sitting at a form. When spend and response time both count, the report should state seconds alongside dollars, so each proposed change was listed with both. With the two columns in view, Amara kept the web form off batch processing and considered batch only for bulk catalogue imports, where no merchant was waiting on screen.